# Can another machine reach the mcpdo daemon?

Nothing off your machine can talk to the daemon that keeps mcpdo connections open in MCP Inspector v2, since it has no TCP port. Local commands reach it in a different way. Windows clients use a named pipe of the form `\\.\pipe\mcp-conn-<hash>`, whose name comes from the daemon directory; with no directory permissions around it, the token alone protects it. Clients on macOS and Linux look in the daemon directory (`~/.mcp-inspector` by default) for the Unix socket `mcpdod.sock`, where the `mcpdod` process listens.